A skill that performed well a month ago is not guaranteed to behave the same way now, because both models and their surrounding infrastructure keep evolving. Anthropic says an author can get early warning of such a shift, ahead of any impact on the team, by testing the Agent Skill against each new model. Catching quality regressions in this way is the first of two important uses that Anthropic names for evals written with skill-creator.